An on-call lead notices that the incident bot was silent all night. Nobody can say whether the night was quiet or the connection had died. Meanwhile the server's operator finds upstream watchers still running for clients that vanished hours ago.

Both problems are addressed by the heartbeat in the MCP Events extension (SEP-3415, created 2026-10-05). A server MUST send periodic keepalive messages on every push stream opened with `events/stream`:

```json
{"jsonrpc":"2.0","method":"notifications/events/heartbeat","params":{"cursor":"historyId_99850","_meta":{"io.modelcontextprotocol/subscriptionId":1}}}
```

While `notifications/events/heartbeat` messages keep arriving, the client knows there is simply nothing to send, and it can distinguish that from a dead connection. The server benefits as well. Writing a heartbeat to a dead connection fails, which reveals that the client has gone, and the server can release the subscription together with any upstream resources behind it.